**Is my stream hanging? I see `content_block_start` for a `compaction` block, and then the whole summary lands in one event instead of chunks.**

Nothing is wrong; that is how the block streams. Under threshold compaction, the beta Claude Messages API feature (`compact-2026-01-12`) that summarizes older context at a token threshold, a `compaction` block behaves differently from text blocks and produces exactly this sequence:

1. A `content_block_start` event.
2. One `content_block_delta` carrying the complete summary.
3. A `content_block_stop` event.

No partial summary text is streamed in between. If your interface needs feedback, show a message like "Compaction started..." on the start event and update it when the single delta arrives.